Elapsed time shown to the model is the signal for limiting seconds on a Claude API task. The model can see how long the task has run and pace itself, though nothing enforces the number. The stop for seconds is a task timeout, enforced by the application's code and invisible to the model. Before showing a clock, check how the target Claude model treats harness text, since some models read it as a possible prompt injection inside or straight after a tool result.